A newly promoted operations director at a furniture maker wants to read how an established software company gets people and AI helpers to work as one team, and she would like to know who is speaking before she trusts the advice. Anthropic's article "Turning conversation into knowledge: how Slack builds human-agent teams" fits that need. It is a conversation with Jaime DeLanghe, Chief Product Officer at Slack, about her best practices for building effective human-agent teams and spreading these ways of working. Anthropic chose Slack as a company that was thinking about such teams long before AI arrived. The director can read it as the second post in Anthropic's series on building human-agent teams. The first post in that series shared what Anthropic learned from building teams with multiplayer AI inside Anthropic itself.